The demand-draft skill in the claude-for-legal litigation-legal plugin takes a position on overreach in demand letters. In its view, a letter that over-asserts "gets a response that catalogs every overreach, shifts leverage, and burns the next round." It holds that the strongest demand letter is the one that concedes what is weak so the counterparty can't.